**Untangling one overloaded config object**

A film festival's programming tool keeps everything in a single structure called `job`: the model name, the prompt, the tool list, the machine to run on, and the status of tonight's schedule draft. Changing any field risks breaking the rest.

Claude Managed Agents (beta) keeps configuration apart from execution, and the structure splits three ways:

- **Agent**, what runs: the model, system prompt, tools, MCP servers (connections to external tool providers) and skills.
- **Environment**, where it runs: an Anthropic-managed cloud sandbox or a self-hosted sandbox on your own infrastructure.
- **Session**, the running instance of the agent within an environment, which performs a specific task and generates outputs.

The festival's prompt and tools go in the agent, the machine choice goes in the environment, and drafting tonight's schedule is a session that references both.